Signatures in the Zoom Video SDK are a common failure point, according to "Forum-Derived Top Questions (Video SDK)", a reference in the Zoom plugin of Anthropic's knowledge-work-plugins repository. The reference states that signatures must be generated server-side. It attaches a warning to that rule: do not ship `sdkSecret` to clients. Elsewhere it lists `sdkSecret` as a server-only input.